**`isError` in a custom tool result**

`isError` is an optional field that a custom tool's handler returns in the Claude Agent SDK. Setting it to `true` signals that the tool failed, so that Claude can react to the failure. It also gives you control over the wording: you compose the message that Claude reads instead of surfacing the raw exception.

```typescript
import { tool } from "@anthropic-ai/claude-agent-sdk";
import { z } from "zod";

const divide = tool(
  "divide",
  "Divide one number by another",
  { a: z.number(), b: z.number() },
  async (args) => {
    if (args.b === 0) {
      return {
        content: [{ type: "text", text: "Cannot divide by zero" }],
        isError: true
      };
    }
    return { content: [{ type: "text", text: `${args.a / args.b}` }] };
  }
);
```